**Claude can find the email but won't send the reply**

A procurement officer asks Claude Desktop to answer a vendor's message. Claude reads the thread without trouble but offers no way to send the response, so she pastes drafts into Outlook by hand.

In Claude for Government, the Microsoft 365 connector stays read-only until an administrator selects at least one write permission. Write permissions let Claude act on the member's behalf, for example by sending mail, creating calendar events or replacing files. An organization owner or tenant administrator opens the Config page, expands the **Microsoft 365** card under **Integrations**, and picks them under **Access**. Each selected permission must also be added and approved on the Entra app registration.

Three actions need one more step: creating sharing links, publishing pages and editing SharePoint lists also require the matching choice under **Optional tools**, which is off by default and needs Claude Desktop 19.9903.0 or later.